On a HIPAA-ready Enterprise plan, Inference hooks, the Claude Enterprise feature that asks an organization's AI security server for allow or deny verdicts, come with fewer controls. The file settings for the beta file checks aren't displayed and can't be used, and **Check prompts and tool calls** can't be turned off. A few other organization types have the same two limits. An organization that already checks files and then moves to this plan loses those checks, and the settings page gives no notice of it.